The retention mode `none` makes Amazon Bedrock block any model that would store requests or responses. When offering zero data retention (ZDR) to end customers, your company's customers, set it in each AWS region that you use, and only in accounts that have ZDR. Check your models beforehand by sending the request under "Check a model's effective mode and allowed modes" in AWS's data retention guide, which exists only on the `bedrock-mantle` endpoint. Leave the mode unchanged on an account or project that serves Claude Fable.